The self-only roster is the smallest useful multiagent setup in Claude Managed Agents (beta). A roster is the list of agents that a coordinator agent may delegate to, and this one holds the single entry `{"type": "self"}`, meaning the coordinator itself. It is the recommended first step for work that splits into independent pieces, and cheaper worker agents are added later. In the Python SDK the block is passed to `client.beta.agents.create(...)`:

```python
multiagent={"type": "multiagent_20261001",
            "subagents": {"type": "enabled", "predefined_agents": [{"type": "self"}]},
            "workflows": {"type": "enabled"}}
```